A developer who wants log output from the Anthropic Java SDK while calling the Claude API can switch it on from the environment. The value `info` enables logging, and the value `debug` is the choice when more verbose logs are wanted. In a shell, the verbose option looks like this:

```bash
export ANTHROPIC_LOG=debug
```

Both values are assigned to the same variable, `ANTHROPIC_LOG`.